**Q: I have a long-running MCP job and a flaky connection. If a disconnect cancels the request, how am I supposed to get my result?**

Use tasks. Under SEP-2575 ("Make MCP Stateless", a Final Model Context Protocol proposal created 2025-06-18), any workload that needs durability or resumability MUST rely on the tasks primitive. Tasks offer explicit mechanisms for fetching results after a connection has dropped. The older approach, resuming an SSE stream by reconnecting with `Last-Event-ID`, is removed by the same proposal, and a connection drop now implicitly cancels the request. Because SEP-2575 is a historical record of the accepted design, read the current MCP specification for the requirements in force.